One call out of many sometimes needs a different identity from the rest of a Go client's Claude API traffic. Under the Anthropic Go SDK v2 and API version `2026-10-21`, add a credential option to that call's arguments, and it takes over from the client's credential for that request:

```go
client.Messages.New(ctx, params, option.WithAPIKey(otherKey))
```

Code that paired a per-request token with `option.WithHeaderDel("X-Api-Key")` can drop the deletion and keep only `option.WithAuthToken`.